Recording only the IPv4 side of a network can leave a gap, because its public IPv6 addresses need listing as well. Gather both kinds for each place that users, servers, and CI connect from: VPNs, offices, proxies, data centers, CI systems, and any self-hosted sandbox workers. Do this up front to avoid a lockout, since the IP allowlist (beta) of a Claude Platform or Claude Enterprise organization denies covered requests from addresses that it doesn't contain.